Marketers who want workflows in Claude for Google Ads, LinkedIn Ads, GA4, Search Console and Google Tag Manager can find all five covered by one plugin in the Claude marketplace. It comes with nine marketing skills, and its developer is HireOtto. The plugin's name is HireOtto Marketing Skills.